A copywriter hired by a brokerage finishes a flyer for everyday investors and assumes it can go straight to print. The supervisor asks what standard the text must meet and whether anyone has to sign off.

For broker-dealer activity, including dual registrants (firms that are both investment adviser and broker-dealer), the SEC compliance checklist in Anthropic's Claude for Financial Advisors plugin points to FINRA Rule 2210. As the checklist summarizes it, retail communications must be fair and balanced, with no exaggerated, unwarranted or misleading claims. The rule also sets principal approval and filing requirements for certain categories of communication.

The flyer's claims are checked against that standard, and the firm determines whether it falls in a category needing approval or filing. The checklist is a July 2026 snapshot, to be verified against current guidance for high-stakes reviews.